**Process steps for a sales performance analysis**

Process steps are instructions that walk Claude through a task in order. When the task is to analyze why a sales team's performance dropped, the Claude Academy course Building with the Claude API advises guiding Claude through five areas: market metrics, industry changes, individual performance, organizational changes, and customer feedback. Naming all five keeps the analysis from focusing on just one potential cause.